At a community sports league, Dmitri volunteers to automate player registration. The online form mixes text boxes, a long notes area, a dropdown for the age group and a tick box for the newsletter, and he wonders what kind of value each one needs.

The `form_input` action in the Claude Messages API browser toolset sets the value of a form element. Its input type is `BrowserFormInputInput`, and it handles four kinds of element: input, textarea, select and checkbox.

The kind of value depends on the element. A checkbox takes a boolean, so the newsletter box gets `true` or `false`. A select takes either an option value or the option's text, which means the age-group dropdown can be set by the label that a person would see. File fields are handled by a separate action, `file_upload`.